**My audit script reads Claude Tag channel settings. If the response lists an environment, that proves it's still active, doesn't it?**

It doesn't. The Claude Tag API (beta, Claude Enterprise only) checks `model` and `environment_id` only at the moment you write them. If the model or the environment changes afterward, responses go on returning the stored value.

Say you set a channel's `environment_id` to an active environment and someone archives it later. Reading the channel still returns that ID. The same holds for a stored `model` value. Your script should treat these two fields as a record of what's stored, and not as confirmation that the model or environment is still valid.